Suppose an application uses Claude Opus 5.5 in Microsoft Foundry on a deployment where inference runs on Azure infrastructure, and it now needs a feature offered only on Anthropic infrastructure. The developer deploys the Hosted on Anthropic version as a second deployment, puts that deployment's name in `model`, and removes the original once requests have shifted over. Going the other way, toward Hosted on Azure, follows the same sequence. This procedure is how a deployment migrates between Foundry's two hosting options.